**Q: I'm running an MCP App server on Express, and I'd like to stop random websites from sending browser requests to it. Is there middleware for that?**

Yes, `originValidation` from `@modelcontextprotocol/express` does this. It takes a list of the sites you accept. In a TypeScript MCP App server it can be set up like this:

```typescript
import { originValidation } from "@modelcontextprotocol/express";
import cors from "cors";
import express from "express";

const expressApp = express();
expressApp.use(cors());
// Reject browser requests from any other site
expressApp.use(originValidation(["localhost", "claude.ai"]));
expressApp.use(express.json());
```

With `["localhost", "claude.ai"]` as the argument, browser requests from any site other than localhost and claude.ai are rejected. Here it is added after `cors()` and before `express.json()`, and the `/mcp` route gets registered after all three.